Anthropic's pptx skill, found in the anthropics/skills GitHub repository, gives Claude instructions for building PowerPoint presentations, including a rule for how long a live deck should be. It sizes the deck to the talk, allowing about 1.5 to 2 minutes per slide. If the audience will be asking questions, the skill says to leave time for them. The figure applies to decks that are presented live.